**Q: I'm product counsel and short on time. If the Launch Radar memo marks a launch "FYI" or "skip", I assume it's cleared and I can read only the flagged ones?**

That assumption is mistaken. The README for Launch Radar, the launch-tracker scanning template in anthropics/claude-for-legal, warns that its triage is a routing decision and not a legal review. "Needs review" means that a product counsel should look at the launch. "FYI" does not mean the launch is fine, and "skip" does not clear it. The advice is to review the full radar rather than only the flagged items, because, in the README's words, "the un-flagged items are where you lose the ones you needed to see."